Claude Opus 5.5 came with two price reductions for usage billed by the token. Anthropic lowered the cost of input and output tokens by 20%, and it dropped the price of reading a cached token, one re-read from cache, by 60%. Anthropic singled out the second reduction as significant, on the grounds that cache reads account for the majority of costs in agentic and coding work.